Midway through a data-cleaning script, Owen, a research assistant on his lab's subscription plan, is stopped by Claude Code with "You've hit your weekly limit". He switches to a different model, tries again, and is still blocked. He asks his admin whether something is broken.

Nothing is broken. "You've hit your weekly limit" and "You've hit your session limit" both refer to a seat-based usage window on a subscription plan. That window is shared across all models, so changing models with `/model` can't restore access. The message itself shows when the window resets, so Owen can read off how long the wait is.

Switching only helps after a model-specific message, "You've hit your Opus limit" or "You've hit your Sonnet limit". For his weekly limit, Owen can run `/usage-credits` to manage or request usage credits in the meantime.